When several sources give hours for the same operation, one has to serve as the basis while the rest check it. Claude for Manufacturing settles this by rank: routing comes first, closed-job actuals second, geometry-derived hours third and first principles fourth. An operation with both a qualifying routing and recorded actuals, for example, takes the routing as its basis and shows the actuals alongside as a cross-check. Anthropic's plugin calls this four-rung ordering the hours ladder, and it belongs to the `quote-build` skill.